*The 400 says content is missing "starting at `messages.2`", but five modules touch our history. Can Claude's API narrow it to one?*

It can't. On preserved-thinking models such as Claude Fable 5.1, three surfaces report an invalidated thinking block: the `input_transformations` array, the `anthropic-thinking-prefix-mismatch` header and the 400 text. None names the line of your code that made the edit.

Combine three sources instead. The header's `pattern` and `changed_validated` fields say where in the request to look; treat them as hints, since the header is unpublished and may be absent. A diff of two consecutive requests, which `prefix_diff.py` produces, shows what changed at that spot. A scan of your code then identifies which of the five modules wrote the change.